**Reference entry: Get Artifact Activity in the Claude API**

Get Artifact Activity is an endpoint in the organization analytics section of the Claude API. An endpoint is the pairing of an HTTP method with a URL path, and for this one the method is GET:

```
GET /v1/organizations/analytics/artifacts
```

The path can be read from left to right. After the `/v1` prefix, `organizations` and `analytics` place the call among the organization analytics endpoints, and the final segment, `artifacts`, names what the call reports on.

Three properties define what comes back.

- **Subject.** The endpoint reports artifact-creation activity, so the event that it covers is the creation of artifacts.
- **Period.** The activity is reported for a given day.
- **Breakdown.** The day's activity is broken out by MIME type. A MIME type is a standard label that identifies the format of a piece of content, so the result separates artifact creation by format.

Anthropic's API documentation lists the endpoint on the page titled Artifacts, at https://platform.claude.com/docs/en/api/organization/analytics/artifacts, under the heading "Get Artifact Activity". The description given there is a single sentence: "Get artifact-creation activity for a given day, broken out by MIME type."